Reusing one shape in several fields of a Claude structured outputs schema means defining it once inside that schema, under `definitions` or `$defs`, and pointing to it with `$ref`. Pointing at a URL instead fails with a 400 error, as does recursion through those definitions. Fields can have any basic type (null, boolean, number, integer, string, array, object), carry a `default`, and be listed in `required`. On Claude 5.5 and earlier models, some rules vary.

```json
{
  "type": "object",
  "properties": {
    "home_score": { "$ref": "#/definitions/score" },
    "away_score": { "$ref": "#/definitions/score" }
  },
  "required": ["home_score", "away_score"],
  "additionalProperties": false,
  "definitions": { "score": { "type": "integer" } }
}
```